`claude_insights_report_deleted` is the Compliance API activity recording that an archived Smart Report was permanently deleted, which means its document was removed. An organization admin can perform the deletion, and so can the delegate who ran the report (a member the organization allowed to run reports on a limited scope). The `report_id` string names the deleted report. A fragment from GET `/v1/compliance/activities`:

```json
{
  "type": "claude_insights_report_deleted",
  "report_id": "insr_01HX..."
}
```